The Anthropic Software Directory Policy sets two rules for how Model Context Protocol (MCP) servers in Anthropic's Directories define their tools. First, MCP tool names must not exceed 64 characters. Second, servers must provide all applicable annotations for their tools, in particular `readOnlyHint`, `destructiveHint`, and `title`. These are among the additional requirements the policy applies specifically to MCP servers listed for Claude.